A wine importer's developer is debugging why a price comparison that Claude ran came back with gaps. She suspects that a supplier site was unreachable and looks for a connection log from the session in the cloud where the chat continued.

The Compliance API for Claude Enterprise has no such log: no endpoint lists the network connections that a session attempts. Network activity is visible only through the tool calls and results that the endpoints return. In Get chat messages, those are `tool_use` blocks, which carry the tool's `name` and `input`, and `tool_result` blocks, which carry the output and are matched by `tool_use_id`.

She can pair those blocks and read what each call requested and returned. If Claude delegated work to a subagent, its web calls are in the remote session transcript. The result is a view of tool activity, not a list of connections.